**A Voyage key is a Voyage key, right? I don't see why it matters whether it came from Voyage AI's own platform or from MongoDB.**

The issuer matters, because these are two different kinds of credential. One is an API key from the Voyage AI platform. The other is a model API key that you create in a MongoDB Atlas project under **AI Model APIs**. The Atlas kind is the one described as working with `ai.mongodb.com`, the host of the Atlas Embedding and Reranking API (geography-scoped Atlas keys use their geography's endpoint instead).

If your application holds a Voyage AI platform key, MongoDB's documentation has a guide for that case, titled "Migrate your applications to use the Atlas Embedding and Reranking API".